Monday morning, a game studio's tools programmer opens Claude Code, which her studio runs on Google Cloud's Agent Platform, and the first prompt fails:

```text
Google Cloud credentials expired or invalid · refresh your Google Cloud credentials (application default sign-in, or the key file in GOOGLE_APPLICATION_CREDENTIALS) and retry · API Error: 401 ...
```

She suspects someone removed her project permissions over the weekend. The message points elsewhere. In Claude Code it means her Google Cloud credentials for Agent Platform expired or were rejected: the request returned a 401, which is how Agent Platform reports credential expiry. Authorization denials arrive as a 403 under a different message, `Google Cloud authentication failed`.

If she authenticates with application default credentials, she runs the `gcpAuthRefresh` command named in the message or `gcloud auth application-default login`, then retries. A hint saying credentials are managed by this environment means she should retry or contact her administrator.